Latest versions of Agent Skills belong in development and testing environments. Running the newest upload there lets a team validate changes before promoting them to production. Production follows the opposite rule and pins each Skill to a specific version. In Claude API requests the difference can come down to the `version` field: leaving it out selects the latest version, which suits a test environment, while production requests should name the exact version to run.